**Status 401 on a message read calls for a new credential**

Status 401 from the Safety Cases API on a message read (a request to read a flagged message) says that the credential is invalid, expired, or revoked. The remedy is to obtain a new one. On Claude Platform, the credential in question is an access token for flagged messages. If `ANTHROPIC_AUTH_TOKEN` still contains an old token there, clear it:

```bash
unset ANTHROPIC_AUTH_TOKEN
```